A contributor who wants to add a major new feature to the Model Context Protocol (MCP), or otherwise change its specification, has to submit the idea in a set form. That form is also the main way the project gathers community input and records its design decisions. It is called a Specification Enhancement Proposal, or SEP. For the format requirements, the status workflow and the full process, the contributor reads the SEP Guidelines.